**One set of source analysis tasks for every tier**

Students in all three tiers of a differentiated social studies lesson get identical source analysis task text, while the teacher gets a plain sentence on each task's difficulty and what to watch for. The `k12-lesson-differentiation` skill in anthropics/k12-teacher-skills stores the two parts together in `differentiation.json`, as a `teacher` value and a `student` value that contains the task:

```
{teacher: "the difficulty and what to watch for, as a plain sentence", student: <the task>}
```

Tasks are filed one per key, under the numbered names `shared.t1` through `shared.tN`.